Sizing up a new reporting job, Ingrid wonders how many round trips her program needs. She wants Claude to analyze a warehouse's inventory files by writing and running Python, and she has sketched a loop that goes back and forth for every command.

With code execution, the Messages API tool that runs Claude's Python in a container on Anthropic's side, her code sends one request and usually gets back the finished answer. She does not relay each command, because the tool runs on Anthropic's infrastructure.

"Usually" has an exception that her program should check for. The API can pause a long-running turn, and it signals this by returning a `stop_reason` of `pause_turn`. Ingrid's code should read `stop_reason` on each response. On `pause_turn`, it sends the response's content back as an assistant message, with the same tools, so that Claude continues.